An engineering manager at a game studio, Priyanka, sees `capability_access_all` in her team's role and tells everyone that they have everything, including every model. A colleague doubts it and asks her to check.

The colleague is right. In the Claude API's List RBAC Role Permissions endpoint, which is for Claude Enterprise organizations only, `capability_access_all` is a blanket `action` on an `organization` resource. It grants every product-feature entitlement (`chat` is one example) with one exception: `inference_hooks_inspection`, which a role holds only through its own permission row. The blanket mode also grants no model-access entitlements.

To settle the exception, Priyanka calls `GET /v1/organizations/rbac_roles/{rbac_role_id}/permissions`, reads all pages, and looks for a separate row whose `action` is `inference_hooks_inspection`. If there is none, the role lacks it, even with `capability_access_all` present.